Someone assisting with a Claude Enterprise rollout may be new to the subject and may not be an Owner of the company's organization. Neither gap blocks them from completing the Claude Academy course "Deploying Claude Enterprise with Confidence." The course expects no earlier exposure, and it treats Owner access as an aid to working along rather than as a condition for finishing.